**Where `claude/code_review` can appear in a policy**

`claude/code_review`, the Claude Approvals classifier that says whether Code Review passed, has two possible placements in the policy file `.claude/approvals.yml`. It can be read in any condition, as in `if: "claude/code_review = pass"`. It can also be listed under a rule's `advisory` key, where a classifier runs and decides nothing. Claude Approvals is in public beta for organizations on Team and Enterprise plans.